Marta, a backend developer, asked Claude Code to write a long database migration along with its tests. Partway through, the reply ran out of room and an error message appeared where the rest should have been. She got used to splitting big requests into small pieces to stay clear of that error.

The limit she hit is the output token limit, the cap on how much text a single response can hold. Claude Code 2.1.0, released January 7, 2026, changed what happens at that point: when a response is cut off by the output token limit, Claude continues automatically instead of showing an error message. Marta can check which version she has installed with this command:

```
claude --version
```

If it reports a version older than 2.1.0, her installation predates the automatic continuation.